**I've wired up plenty of template APIs, so when Canva autofill returned `AUTOFILL_FIELD_NOT_FOUND` in the small-business plugin's canva-creator skill, I assumed the brand template ID was wrong. Is that it?**

No, the error is about a field name. The Canva Connect API reference in the canva-creator skill, from Anthropic's small-business plugin, describes `AUTOFILL_FIELD_NOT_FOUND` as a template field name mismatch. Autofill is the Enterprise feature that populates a brand template's variable fields and creates a new design, using names like `Headline` in the request's `data` object.

The reference's fix is to fetch the template and re-read its field labels:

```
GET /brand-templates/{id}
```

The labels are in `dataset[].label`, with values such as "Headline" or "ProductName". Compare those with the names your autofill request sent.